**Security briefing: how validate-plugins handles external plugins**

The validate-plugins GitHub action, in anthropics/claude-plugins-community, clones contributors' repositories in step 30, its external plugin validation step. Its security model limits what those repositories and their marketplace entries can do.

**Before the clone.** An SSRF guard compares the host of the URL with the `allowed-hosts` input, whose default is `github.com gitlab.com bitbucket.org`. Bare IP addresses are always rejected.

**At the shell.** The values that a contributor controls are `url`, `repo`, `sha` and `path`. The action re-validates all of them with `assert_safe_*` helpers immediately before shell use, in addition to its invariant checks (the static rules numbered I1 to I11). Every interpolation is double-quoted, and every git invocation carries the `--` end-of-options marker.

**Inside the clone.** Each plugin is cloned into an isolated temp directory and checked out at the exact pinned SHA. The only thing run there is `claude plugin validate`, a static manifest check. No code from the cloned repo is executed.

**When the manifest is missing.** An entry marked `strict:false` may have no `plugin.json`. Step 30 then writes a synthesized minimal manifest into the isolated clone directory before validating, using `jq -n`, a system tool. Producing that manifest involves neither reading nor running anything from the cloned repo, and the clone directory is discarded after validation.

**The consumer's part.** The workflow that uses the action should set read-only access to repository contents:

```yaml
permissions:
  contents: read
```